**I'm new to curl. The example for Claude's per-user usage report has `-d`, which I thought meant a POST. How does the start date get sent?**

The legacy Get Per-User Token Usage endpoint for Claude Enterprise organizations, `/v1/organizations/analytics/user_usage_report`, is a GET. The example pairs `-d` with `-G`, so the value travels as a query parameter:

```bash
curl -G https://api.anthropic.com/v1/organizations/analytics/user_usage_report \
    -H "Authorization: Bearer $ANTHROPIC_API_KEY" \
    -d 'starting_at=2026-09-01T00:00:00Z'
```

`starting_at` is the inclusive start of the range, written as a timezone-aware RFC 3339 timestamp; the trailing `Z` supplies the time zone. It can't be earlier than 2026-01-01T00:00:00Z, and on the first page it must fall on a UTC day no more than 456 days before the current UTC day. The key needs the `read:analytics` scope.